"What ready-made commands would we actually get?" asks Mei, an engineering lead who is deciding whether her team should adopt a plugin for workflow development in Claude Code. Her engineers spend their days setting up the skeletons of new projects, tracking down errors, measuring how well results turn out, and handling credentials.

The Claude marketplace listing for Output.ai answers with a number and four areas. The plugin, a workflow development toolkit for Claude Code, includes 40+ slash-command skills, meaning skills that a user calls as slash commands. The listing says that they cover scaffolding, debugging, evaluation and credential management. Those areas line up with the four chores on Mei's list, in the same order. The skills are one part of Output.ai, which also adds 5 specialist agents and a SessionStart hook.